**`instructions` and its list of sources**

`instructions` is a Claude Tag setting whose text is joined from every level: the Slack channel, its workspace, and the organization-wide Slack defaults set in claude.ai. For that reason the Claude Tag API (beta, Claude Enterprise only) reports its origin in the `sources` object as a list instead of a single source object. When only the Slack defaults supply text, the entry is still a list:

```json
"instructions": [{ "type": "slack_default" }]
```